The import from Claude (third-party) was improved in Claude Desktop v2.42304.0 on 2026-10-15, so that copied scheduled tasks keep their files and folders. Two more improvements depend on device management having turned the import on and on no HIPAA restriction applying. Under those conditions, Settings > Import offers the user's instructions for Claude and Cowork, and tasks keep their tool approvals for local MCP servers that are unchanged.